**Keeping definitions and ticket text apart in a classification prompt**

When one prompt carries both a list of class definitions and the text to be classified, XML tags let Claude parse the two parts easily. For insurance support tickets, the definitions go between `<categories>` tags and the customer's message goes between `<ticket>` tags. The closing instruction reads "Respond with just the label of the category between category tags." Double-brace placeholders mark where the values belong, and two chained Python string calls on the template substitute them. This is how the `simple_classify` function in the Claude Cookbook guide "Classification with Claude" builds its prompt.

```python
.replace("{{categories}}", categories)
.replace("{{ticket}}", X)
```